An employee who opposed discrimination or took part in a proceeding has engaged in protected activity, the first of three prima facie elements in an employment template from Anthropic's claude-for-legal repository. Next comes a materially adverse action, one that would dissuade a reasonable employee from such activity, and then a but-for causal link joining the two. The claim-chart skill treats these as the baseline, to be confirmed before mapping, for Title VII retaliation, citing *Burlington N. & S. F. R. Co. v. White*, 548 U.S. 53 (2006), and *University of Texas Southwestern Med. Ctr. v. Nassar*, 570 U.S. 338 (2013).